**Our Chatbase bot sometimes says "I don't know" or gets things wrong. How would Claude help me fix that?**

Through the Chatbase MCP server, Claude can work through the problem in steps. It searches and exports conversations and call transcripts, and finds the questions your Chatbase AI agent could not answer. It then adds or edits knowledge sources, which are the content the agent is trained on: links, text, or Q&A. Finally it retrains the agent. One condition to plan for is that export is off by default, so exporting conversations depends on the permissions you choose. A sample request from the Claude marketplace listing is "Find the questions my agent couldn't answer this week and turn the top ones into Q&A."